**Q: Can I decode the Claude Tag API's page token and build my own to skip ahead a few pages?**

No. Treat the cursor as opaque: don't parse it, edit it, or make one up. A list response in the Claude Tag API (beta, Claude Enterprise organizations only) includes `next_page` while more results remain. Copy that value exactly into the `page` parameter of your next request, and keep going until you receive this:

```json
"next_page": null
```

Every other query parameter should stay as it was on the first request. In particular, `include_inherited`, which chooses between stored and inherited values, can't change partway through; doing so returns `400`. In the C# and Go SDKs, the names are `Page` and `IncludeInherited`.